**How to Set Up the Operations Plugin**

The Operations plugin in anthropics/knowledge-work-plugins supports ops teams with vendor management, process documentation, change management, capacity planning, compliance tracking and resource planning. Its main target is Cowork, Anthropic's agentic desktop application, and Claude Code can run it too.

**Step 1: Install.** Add the marketplace first, then install the plugin from it:

```bash
claude plugin marketplace add anthropics/knowledge-work-plugins
claude plugin install operations@knowledge-work-plugins
```

**Step 2: Personalize.** Create a local settings file at `operations/.claude/settings.local.json`. The README gives this template:

```json
{
  "company": "Your Company",
  "team": "Operations",
  "reportingCadence": "weekly",
  "approvalChain": ["Manager", "Director", "VP"],
  "complianceFrameworks": ["SOC 2", "ISO 27001"],
  "fiscalYearStart": "January"
}
```

Replace the template values with your own. If you leave this information unconfigured, the plugin asks you for it interactively.

**Step 3: Connect tools, if you want them.** MCP integrations link the plugin to outside tools. The README names six categories, each with example products:

- ITSM (IT service management), such as ServiceNow or Zendesk, enables ticket management, change requests and incident tracking.
- A project tracker, such as Asana, Jira or monday.com, provides project status, resource allocation and task tracking.
- A knowledge base, such as Notion or Confluence, supplies process docs, runbooks and policies.
- Chat tools, such as Slack or Teams, support team coordination, approvals and status updates.
- Calendars, such as Google Calendar or Microsoft 365, handle meeting scheduling and deadline tracking.
- Email, such as Gmail or Microsoft 365, covers vendor communications and approvals.

For the full list of supported integrations, or to check which tools are connected, consult the plugin's CONNECTORS.md file.